**`claude plugin validate` in Claude Code 2.1.323**

`claude plugin validate`, the Claude Code command that checks a plugin, gained two abilities in version 2.1.323. It now type-checks a plugin's TypeScript hooks module. Each type-checking finding is reported as a warning, and running the command with `--strict` makes it fail on such a finding. The command also shows the `$` nouns that a mod's `engine.create` hook adds, withholds or replaces.